**Repeatable `--reference-image` flag in QuickDesign**

The `--reference-image` flag of the QuickDesign command-line tool can be repeated so that one generation receives several photos. According to the multi-reference pattern document of the QuickDesign skill, published in the anthropics/claude-plugins-community repository, two commands accept it this way. One is image editing with the nano-banana-2 model, and the other is video generation with Seedance 2.0 R2V, where R2V stands for reference-to-video.

```bash
quickdesign image generate --model nano-banana-2 \
  --reference-image /path/to/avatar.jpg \
  --reference-image /path/to/product-side.jpg

quickdesign video generate --provider seedance \
  --reference-image /path/to/banana-edit.png \
  --reference-image /path/to/product-side.jpg
```